**New here. Skills and plugins sound like the same thing to me. What's the difference in Claude?**

They differ in scope. In the unified Claude experience, where chat and Claude Cowork share one conversation, a skill is a written description of how you like a task done. Claude follows those steps whenever that task comes up, so you don't have to explain your method each time. You can find existing skills or write your own.

A plugin is a package that bundles skills and connectors for your role. Connectors are the apps you've linked to Claude, such as Google Drive, Gmail, or Slack. If you want Claude to handle one task your way, reach for a skill. If you want a role-oriented set of skills and connectors together, install a plugin.